Only one platform requires checking a short model list before counting a Claude prompt's tokens in advance. Microsoft Foundry, both Claude Models on Google Cloud offerings (Google managed and Anthropic managed), Claude Platform on AWS, Amazon Bedrock and the Claude API offer Messages API token counting for all models. The exception covers just Claude Haiku 4.5, Claude Sonnet 4.6, Claude Opus 4.5 and Claude Opus 4.6, using Amazon Bedrock's `CountTokens` API. That platform is Amazon Bedrock (bedrock-runtime).